# Worked Example: One Zoom Meeting App, Three Sets of Requirements

This example follows a Windows meeting application through three versions, applying the advice that the Zoom plugin's Meeting SDK (Windows) skill gives for choosing a custom UI approach.

**Version one: a window with its own toolbar.** The team wants its own layout and its own buttons around the video, wants to ship quickly, and has no reason to touch video pixels. The skill matches each of these conditions to the SDK-Rendered approach, in which the Zoom SDK draws video inside an `ICustomizedVideoContainer` and the application only positions the elements.

**Version two: one pop-out window.** Next, the team wants a single participant in a separate window while the main view stays unchanged. SDK rendering cannot do this alone, because its video elements are regions within one container. The skill's answer is the Hybrid approach, intended for developers who want easy SDK rendering for the main view and raw frames only for particular purposes, such as recording or one pop-out window. The steps are:

1. Initialize with `ENABLE_CUSTOMIZED_UI_FLAG`.
2. Create an `ICustomizedVideoContainer` for the main view.
3. Call `createRenderer()` and `subscribe()` to get raw data for the specific user.

The container and the renderer can run simultaneously.

**Version three: separate windows and video analysis.** Finally, the product changes shape: participants now appear in separate windows, and a machine learning model examines the video. The skill lists both needs, separate windows and computer vision or ML work, under the Self-Rendered approach. With `IZoomSDKRenderer`, decoded YUV420 frames arrive through `IZoomSDKRendererDelegate::onRawDataFrameReceived(YUVRawDataI420*)`, and the application draws them with its own engine. The team should expect more code and, unless rendering is GPU-accelerated, higher CPU usage.